**Threat model: who can write to the system channel of a Claude session?**

*Asset.* The system channel of a live conversation. Mid-conversation system messages open it partway through, as a `role: "system"` message in the Messages API or a `system.message` event in Managed Agents.

*Scope.* On the Claude API and on Claude Models on Google Cloud (Anthropic managed), both products offer the feature on an identical set of models: Claude Haiku 5.5; Claude Sonnet 5.5 and 5.6; Claude Opus 4.8, 5, 5.5 and 5.6; Claude Mythos 5, 5.1 and 5.2; and Claude Fable 5, 5.1 and 5.2.

*Why it matters.* These models treat system content as instructions from the operator and follow it. Whatever text is placed there gains operator-level authority, whoever wrote it.

*Attack path.* An application fetches a web page, a document or a tool's raw output and copies it into a system message. A planted sentence in that material is then read as an operator instruction.

*Duration in Managed Agents.* A `system.message` event applies to the current turn and to all later ones, so its effect is not confined to a single reply. The event is also the route for adding system instructions mid-session, because the agent's `system` field is fixed until the session ends. That makes the code that sends these events worth reviewing.

*Controls.*
1. Never place text from outside the conversation directly in a system message.
2. Leave tool output, retrieved documents and web content in `tool_result` blocks.
3. Keep applying Anthropic's guidance on mitigating jailbreaks and prompt injections.